**First steps in a SITeS order for Claude**

To order Claude under California's Statewide IT Shared Services (SITeS) program, a buyer begins by getting the order sized correctly. That work is done with Anthropic's public sector team and starts when the buyer submits a Contact Sales form. Next, the buyer picks out just the SKUs it needs from the contract's Exhibit B (pages 25–26) and enters them on the Statewide Telecommunications/IT Order Request, available electronically at cadtprod.service-now.com/ostp. That request is known as Std. Form 20A.